# How to confirm that Claude Tag can reach Jira and Confluence

The **Jira & Confluence** connector in Claude Tag gives Claude access to an Atlassian Cloud site. With it, Claude can search and read Confluence pages and read, comment on, and update Jira issues. It signs in as a dedicated Atlassian account created for Claude, using that account's API token. After you click **Connect**, run a short test.

**1. Pick a channel where the connector is on.** The first credential you add for a service from the **Claude's connectors** tab is on in every workspace and channel once it is saved. If you gave the connector narrower reach, test in a channel it covers.

**2. Start a new thread.** A fresh thread is the place to run the check.

**3. Request a single item.** Ask Claude to fetch one Jira issue or one Confluence page, identified by its key or its URL. Choose an item in a project or space that the dedicated account belongs to, because the connector can read only what that account can read. For a Jira issue, the message can be this short:

```text
@Claude can you read PROJ-123 from Jira?
```

Swap `PROJ-123` for an issue key from your own site.

**4. Look at Atlassian's audit log.** The fetch is recorded there under the dedicated account, for example `claude@yourcompany.example.com`. Searching for that account's activity shows the call from the Atlassian side.

One credential covers Jira and Confluence on the same Atlassian site, so either kind of item works as the test subject.